A job in an MCP App that might run for a minute or more shouldn't keep Claude's call waiting. Split it across two tools in the view: one begins the job and returns at once, and the other reports how it turned out. Without the split, Claude can end up with an error result saying that the view didn't respond and the action might have happened. The threshold is 45 seconds, excluding the user's approval, and it is the time-to-respond limit on app tools.